A brief description of a project or business, which the user must supply, is the starting point for getting a new B12 website made with AI through Claude. The B12 plugin's listing in the Claude marketplace claims that the site arrives in seconds and describes it as professional, engaging and user-friendly. The skill that turns that description into a website is Website Generator, whose identifier in the B12 plugin is `website-generator`.